**What the recorded attempt count enables**

The attempt count, saved on each result row of a Claude API eval, states how many tries the row took. It serves two purposes. Latency figures can be computed with retries excluded. And the comparison of attempts run with attempts scored becomes readable in the eval's own data, where otherwise only the bill would reveal it.